**I heard Notion lets you hand tasks to Claude straight from a task board, dozens at a time. Is that accurate?**

Yes. Notion built its agent orchestration on Claude Managed Agents, Anthropic's APIs for building and deploying cloud-hosted agents, so that teams can delegate real work directly from their task boards. That work ranges from coding to client deliverables. According to Anthropic's Notion case study, a team can kick off 30+ concurrent agent tasks from a single task board. The results are then routed to the right people for review.